**EFS eligibility list: two delivery routes**

The Enterprise Frontier Safeguards (EFS) eligibility list reaches a platform in one of two ways. The first is a download with the API, and the list and marking samples need the latest client SDK or `ant` CLI. The second is for platforms that can't use the API: ask the Anthropic account team for the list and each new version, which they send as a CSV file with that version's ID. The Claude Console has no download for it.